**Giving a LangChain agent Claude as its LLM**

To use Claude as the chat completion LLM of a LangChain agent, the Claude Cookbook RAG agent tutorial of March 14, 2024 (Python, langchain-anthropic 0.1.4) supplies two values: a Claude API key, which is required, and the model name `claude-opus-5-5`. For a faster agent, a code comment proposes replacing "opus" with "sonnet" in that name. Both values are passed to the `ChatAnthropic` class from the `langchain_anthropic` package:

```python
from langchain_anthropic import ChatAnthropic

llm = ChatAnthropic(ANTHROPIC_API_KEY=ANTHROPIC_API_KEY, model_name="claude-opus-5-5")
```